The owner of a small software company wants to put a glowing quote on her homepage. The person quoted is a real customer, but he also has a business relationship with her company, and she is unsure whether visitors need to be told.

Testimonials and reviews are one of the fact patterns covered by the marketing-claims-review skill, in the product-legal plugin of Anthropic's claude-for-legal repository. According to the skill, material connections between the speaker and the advertiser are typically disclosable. Here the speaker is the customer and the advertiser is her company.

The skill does not supply fixed wording or a fixed position on the page. It tells Claude to research the current rules on the form and placement of the disclosure, since disclosure regimes are updated frequently. If Claude cannot verify the current standard, the skill says to flag it for attorney verification rather than state it.